**Q: I'm designing a thin `ask()` wrapper over the Claude Messages API that returns a string. Can it hand back the reply's content field directly?**

That field isn't a string, so the wrapper has to extract the text first. In the Anthropic SDKs, a reply's content is a collection of blocks. Python and TypeScript expose it as `message.content`, while C# and Go capitalize it as `message.Content`.

The Claude API quickstart treats the collection the same way in all four languages: loop over the blocks, confirm that a block is a text block, and only then read its text. The result is Claude's answer as text. In Python the pattern is:

```python
for block in message.content:
    if block.type == "text":
        print(block.text)
```

TypeScript tests `block.type === "text"`, C# calls `block.TryPickText(out var textBlock)`, and Go asserts `block.AsAny().(anthropic.TextBlock)`. Your wrapper can collect the text where this loop prints it.